Priya leads a small team building a tutoring app with live video. They plan to ship on Android phones, iPhones, Mac desktops and a Unity-based classroom, and she wonders whether each app needs its own way of asking the server for permission to join a call, and its own test plan.

The Video SDK Token Contract Test Spec answers this with a single design. It is a reference file of the video-sdk skill in the partner-built Zoom plugin, kept in Anthropic's knowledge-work-plugins GitHub repository. Its purpose is to define one backend token contract and one validation sequence used by Android, iOS, macOS and Unity Zoom Video SDK clients. The contract fixes which fields a client sends and which it gets back, so Priya's team can build one token service and run the same checks against all four clients.